**I'm new to the pdf-viewer plugin. When Claude opens a file with `display_pdf`, what does it pass in and what does it get back?**

In the view-pdf skill from Anthropic's anthropics/knowledge-work-plugins repository, `display_pdf` accepts three inputs. `url` is a local file path or an HTTPS URL. `page` is the optional initial page and defaults to 1. `elicit_form_inputs`, when `true`, prompts the user to fill form fields before the document is displayed.

The call returns a `viewUUID`, the identifier that Claude passes to later `interact` calls on that viewer. If the PDF has fillable fields, it also returns `formFields`, listing each field's name, type, page and bounding box. The skill tells Claude to use those coordinates for signature placement.